# Where tfcompat's Test Values Come From, and Which Rules Slip Past

`tfcompat`, the breaking-change checker in anthropics/terraform-provider-anthropic, compares an older provider checkout (OLD) with a newer one (NEW) using configurations it generates itself.

## Building configurations

Proposals are drawn from OLD's schema, and only those OLD accepts are kept. The search ends once each path has been set in one configuration and each optional path has been left out of one. For values, the tool reads attribute descriptions (quoted literals, numbers, `Available values`, file paths), reads OLD's error messages, and tries edge-case probes.

## Descriptions as test input

Since descriptions feed the search, a wording edit can affect coverage. If a value is removed from a description, the next pull request may report the path as `uncovered`, the finding kind for a path the tool could not test. The tfcompat README recommends running the changed checkout against itself to check for this.

## Rules that go undetected

- A value rule whose limit never appears in one of OLD's errors. Regular expressions, silent custom checks, and semantic equality belong here.
- A new length limit on an attribute whose description lists its values.
- A rule between two fields that OLD never allows together.
- A plan-time rule triggered by a value beyond the first two tried, by two fields being present together, or by one field changing alone. At create the reach is narrower, because only the first value is planned.